**Which header is optional on a file metadata request**

A request for file metadata in the Claude Compliance API can leave out one of its two listed headers. The one that may be omitted is the string header `x-api-key`, which is optional. The other, also a string, is not marked optional, holds a value such as `2026-10-21`, and is named `anthropic-version`. This applies to Get file metadata, `GET /v1/compliance/apps/chats/files/{claude_file_id}`.